Amara maintains an internal dashboard for a news publisher. She needs to plan its columns before pulling workspace limit data out of Terraform, so she asks which fields each row will carry.

Each entry in `items` of the `anthropic_workspace_rate_limits` data source, part of the Anthropic Terraform provider (public beta), has five read-only attributes. `group` is the rate-limit group that the entry's limits apply to. `limits` holds the workspace's limiter values for that group. `models` lists the model names covered and is `null` for groups that are not model groups. `rate_limit_id` is the `id` of the organization's RateLimit entry that this entry applies to. `workspace_id` is the ID of the workspace it applies to.

```hcl
data "anthropic_workspace_rate_limits" "desk" {
  workspace_id = var.workspace_id
}

output "org_entry_ids" {
  value = [for i in data.anthropic_workspace_rate_limits.desk.items : i.rate_limit_id]
}
```